**Planning a launch date without a review step**

A team scheduling the release of its Linked billing app (Claude Platform OAuth, in beta) usually has to leave room for Anthropic to review the app after publishing. That allowance is unnecessary if the team's organization pays for API usage through invoices from Anthropic instead of prepaid credits. Anthropic doesn't review these apps, so publishing and going live happen together, and eligible customers can link from then on. The arrangement that removes the review is called invoiced billing.